A security researcher who has identified a potential vulnerability and wants Anthropic to know about it needs the submission instructions. Those are found under the heading "How to Submit a Report," one of the sections of Anthropic's Responsible Disclosure Policy. Anthropic asks researchers reporting a security vulnerability to review that policy, and it says it values good-faith work of this kind.